Each month Kwame, an Owner on an online retailer's Team plan, builds a spreadsheet by asking forty developers to estimate how much code they took from Claude Code. The answers arrive late and are mostly guesses.

The Usage tab of Claude Code analytics, under Analytics > Claude Code, already holds this list. Its individual usage view shows every team member's email address next to the total lines of code that person has accepted in the current month. When Kwame wants to check one developer, he searches for that user. For the whole spreadsheet he clicks the "Export" button, which generates a CSV file of members' email addresses and total lines of code.

If someone is missing from the report, that person should run `claude update`, because version 2.0.28 is the first Claude Code version to support the feature.